**Chatty question, sorry. Besides our Docker Compose stack for self-hosted Claude Managed Agents, we have a couple of workers on separate machines. Before upgrading I was going to send their stop requests to `api.anthropic.com`. OK?**

Stopping them is right, but the address is wrong. The stop requests go to your self-hosted server, not to `api.anthropic.com`.

Any worker that runs outside the Compose stack needs each of its sessions stopped gracefully before the upgrade. The same rule covers workers outside the sandbox chart on Kubernetes. Do this after your clients have stopped sending messages and no session is running, while the server is still up. Once the requests are sent, wait until no work item is in the `stopping` state, and only then move on to stopping the sandboxes.